When the connection fails, a meal-planning app wipes the screen and shows an apology, and the half-written weekly menu is gone for good. The menus stream from Claude Opus 4.5 through the Python SDK, and the developer wants to pick up where the text ended.

Recovery on Claude 4.5 models and earlier begins by capturing the partial response: everything that arrived successfully before the error. Collecting chunks in a variable outside the `try` block keeps them.

```python
client = anthropic.Anthropic()
partial = ""

try:
    with client.messages.stream(
        model="claude-opus-4-5-20251101",
        max_tokens=1024,
        messages=[{"role": "user", "content": "Plan a week of dinners."}],
    ) as stream:
        for text in stream.text_stream:
            partial += text
except Exception:
    print("Interrupted. Saved so far:", partial)
```

On these models, the saved text then opens a new assistant message in a follow-up request. Tool use and thinking blocks can't be partially recovered, and partial output from structured outputs or strict tools should be discarded and the request resent.